# Runbook: deciding whether to execute a streamed tool call

**Scope.** This runbook applies to Claude API clients whose user-defined tools set `eager_input_streaming: true`. That setting turns on fine-grained tool streaming, in which tool input reaches the client without server-side buffering or JSON validation. Follow these steps when a streamed response ends.

**Step 1: Assemble the input.** Join the fragments you accumulated for the call. No server check stands behind this string, so it may be incomplete or malformed.

**Step 2: Read the stop reason.** The stop reason reports why the response ended. A value of `max_tokens` means a parameter may have been cut off partway through.

**Step 3: Parse with a guard.** Wrap the JSON parse in error handling. If it fails, skip execution and use your path for returning the unparseable input to Claude.

**Step 4: Apply the strict tool rules.** If the call targets a strict tool, three more points apply:

- Uneven delivery is possible. Even with fine-grained streaming on, the input of a strict tool can come in larger parts, or in one piece at the end of the call. A preview that stays quiet and then fills up is consistent with this.
- The call's content block can remain open, with its input cut short. Execute the tool only if the stop reason is `tool_use`.
- An open block must stay out of the next request. Leave it out when you assemble the messages you send back.

**Quick reference for a strict tool call**

| Observation | Action |
|---|---|
| Stop reason is `tool_use` | Running the tool is allowed |
| Any other stop reason | Don't run the tool |
| Block still open | Don't send it back |